**I approved an Instagram design. Claude will generate a new one for Facebook and LinkedIn, correct?**

No, it is told to reuse the one you approved. In the social-content-engine skill from Anthropic's Small Business plugin, one approved design feeds several placements, and Claude resizes that asset rather than generating a new one. The skill gives two reasons: resizing costs a fraction of the quota, and it keeps the campaign visually consistent. An approved 1080×1080 square feed post, for instance, is resized to 1200×630 for the Facebook feed and 1200×627 for LinkedIn. The caption is adjusted for each channel, while the design comes from the same approved asset.